**Q: Some questions in my Claude API eval ask for things like a library's latest version or a product's price. Anything special about grading those?**

They can go stale. Cases that reference live facts, including prices, dates, API responses and library versions, have gold answers (the expected outputs the grader compares against) that were right only as of their last check. Once the fact changes, a model giving the currently correct answer is marked wrong against the outdated key.

So ask when those gold answers were last verified. If a library has shipped a release since then, a "latest version" case now penalises accuracy. Re-verify such answers before trusting failures on them.